**Installing Claude Code without changing `PATH`**

Someone who manages `PATH` by hand may not want an installation to touch shell startup files, or the user `PATH` on Windows. Claude Code v2.1.361 and later can skip the step that adds `~/.local/share/claude/bin` there, whether the install comes from the installer or from `claude install`. The way to ask for this is `CLAUDE_CODE_INSTALL_SKIP_PATH` with the value `1`. Timing matters: the assignment belongs in the shell, ahead of the installation. In Windows PowerShell it looks like this:

```powershell
$env:CLAUDE_CODE_INSTALL_SKIP_PATH = "1"
claude install
```